# Five mistaken beliefs about version changes and workload authorization grants

Workload authorization grants (WAG, in beta) let a self-hosted Claude Managed Agents server get an OAuth access token for each agent. The server signs a grant, which is a short-lived JWT naming the agent, and trades it at the authorization server that protects an MCP server. These beliefs about upgrades and rollbacks are wrong.

1. **"An upgrade is internal to our servers."** A new release can change grants. Before upgrading, check its `CHANGELOG.md` for such changes and inform each authorization server's administrator.

2. **"The older release explains how to get back to it."** The full rollback steps come from the documentation in the archive of the release that you're leaving.

3. **"Any release with grants accepts our current settings."** A release that lacks `client_id` under `agent_identity.wag` can't start if `client_id` is set. Releases 0.17 and earlier lack grants altogether and can't start with `agent_identity.wag` set.

4. **"Without its `wag` credential, a session stops calling the MCP server."** A `wag` credential is the vault entry that applies a grant to an MCP server, and a restore can remove it. Sessions go on calling that MCP server, with another credential or with none.

5. **"Listing an authorization server as an audience is harmless."** During a rollback, neither the issuer URL nor the token endpoint of any authorization server belongs in the old release's `agent_identity.direct.audiences`. Otherwise an MCP server could offer an agent token there as a grant.